Seven minutes per piece can come from tool changes alone: fourteen of them at an assumed 0.5 min each. Should the measured time be 0.15 min, that one default makes up most of a 36% gap between two estimates, and the estimator needs to see that the plant's own default is the variance and the cutting is not. For this reason the Claude for Manufacturing quote-build skill lists any assumed plant value as a variance driver, with its `Basis: assumed` tag, once it accounts for more of the gap than the variance threshold.